**Q: How does an idea usually get from "people keep hitting this problem" to an actual proposal for the MCP spec?**

The usual path in the Model Context Protocol (MCP) project passes through two kinds of group. First an interest group frames the problem. Then a working group takes it on and solves it, and that working group sponsors any Specification Enhancement Proposal (SEP) that results. The working group may already exist, or it may be a new one that the interest group starts through the project's process for forming a group. So a problem without a fitting working group today can still move forward once the interest group starts one.